The head of an in-house legal team wants a list of upcoming renewals that she can forward, showing what each contract costs, who owns it and what to do next.

The Mode 2 report of the renewal-tracker skill, in the commercial-legal plugin of Anthropic's claude-for-legal repository, has that shape. Its template has one table per urgency band (0–13, 14–44 and 45–89 days until the cancel-by deadline), each with these columns:

```markdown
| Counterparty | Cancel by | Renewal date | Annual $ | Owner | Notes |
```

Recommended actions follow the tables. One asks the business owner whether to keep the contract. Another applies where pricing is uncapped, so that the team gets a competing quote while it still has leverage:

```markdown
- [ ] [Counterparty] — ping [business owner]: do we want to keep this?
- [ ] [Counterparty] — pricing is uncapped; get a quote from an alternative before we lose leverage
```